An empty region segment never appears in the IAM identifier of a Claude Platform on AWS workspace, because that segment always carries the region to which the workspace is bound. The identifier ends with `workspace/` followed by the tagged `wrkspc_...` ID that requests send in the `anthropic-workspace-id` header. Joined with the account ID and the `aws-external-anthropic` service prefix, these parts form the workspace ARN, for the resource type `workspace`:

```text
arn:aws:aws-external-anthropic:{region}:{account-id}:workspace/{workspace-id}
```